An operations lead at a small investment firm supports bankers, stock analysts and a buyout team, and she wants to know which ready-made tasks each group could hand to Claude.

Anthropic's Claude for Financial Services repository on GitHub (anthropics/financial-services) answers this with its Skill & Command Reference. A skill is domain expertise that Claude draws on automatically when it is relevant, and a slash command is an action triggered explicitly. The reference lists both for four vertical plugins:

- financial-analysis: core modeling, Excel, deck QC
- investment-banking: deal materials and execution
- equity-research: coverage and publishing
- private-equity: sourcing through portfolio operations

Not every skill has a command. For instance, dcf-model is paired with `/dcf`, while clean-data-xls has none. She can match each team to a plugin, starting with financial-analysis, which carries the shared modeling skills and all data connectors.